**Removing a Claude project without opening it**

A project that is no longer wanted can be removed straight from the list of projects in Claude. Each project has a "..." button in its upper right corner; choosing "Delete" from that menu brings up a pop-up, and "Yes, delete" confirms the action. Archived projects are the exception, since they show no delete option until unarchived. The list where this happens is the Projects page, claude.ai/projects.